**If only message 30 of 40 changed, shouldn't Claude's cache read count equal the first 29 messages and point me to the culprit?**

Not reliably, because cache reads don't stop at the first changed byte. On the Claude API, a read can land only at a position where an earlier request wrote a breakpoint, the point up to which a prompt prefix is cached. When the prefix breaks, `cache_read_input_tokens` collapses, often to zero. The `usage` fields therefore tell you that the prefix broke and leave the location unknown.

Two methods find the exact point. You can log consecutive request payloads and diff adjacent pairs. Where the platform offers it, you can opt in to cache diagnostics, a server-side comparison enabled by including a `diagnostics` object on every request.